Priya runs operations for a logistics company whose Claude agents start on a cron schedule overnight. Each morning she wants a plain history of what fired, and so far she has kept a spreadsheet by hand.

The Claude API's List Deployment Runs endpoint, part of the Managed Agents beta, returns that history. A deployment run records one firing of a deployment, either by its schedule or manually. The call is a GET request to `https://api.anthropic.com/v1/deployment_runs`, and it works with no query parameters and no request body:

```bash
curl https://api.anthropic.com/v1/deployment_runs \
    -H 'anthropic-version: 2026-10-21' \
    -H 'anthropic-beta: managed-agents-2026-04-01' \
    -H "Authorization: Bearer $ANTHROPIC_API_KEY"
```

Because `deployment_id` is omitted, Priya gets runs from all deployments in the workspace. Because `limit` is omitted, a page holds at most the default of 20 results.